A connector declared in `.mcp.json` may not really be wired up, and a check mark based on the declaration alone would mislead users. For that reason ✓ is reserved for cases where an MCP tool call actually succeeded, while configured-but-untested connectors are marked ⚪ and given a one-line how-to for confirming. Claude receives this instruction for probing integrations from the cold-start-interview skill, the setup interview of the legal-clinic plugin in Anthropic's claude-for-legal repository.